**I still use the older `.claude/commands/` files. If I sort them into subfolders, does the slash command change?**

Yes. Custom command files keep working in Claude Code, and their location determines what you type. A file directly under `.claude/commands/` uses its file name without the extension. A file in a subdirectory gets a prefix: the subdirectory path relative to `commands/`, with each `/` replaced by `:`, followed by the file name without the extension.

```
.claude/commands/deploy.md              →  /deploy
.claude/commands/frontend/component.md  →  /frontend:component
```

Moving `component.md` into a `frontend` folder therefore means you type `/frontend:component`. With deeper nesting, every slash in the subdirectory path turns into another colon.